An overnight job that tags a backlog of support tickets with Claude has no user waiting on a screen, so an immediate reply adds nothing to it. Work of this kind can be billed at half the standard price, with the 50% reduction covering all token usage, provided that the requests are handed over for asynchronous processing. The Claude Platform feature for this is the Message Batches API, reached at `POST /v1/messages/batches`.